A math homework helper raises how hard Claude works when a student reaches the proof exercises, using a message inserted mid-chat. After the app summarizes the long session, the developer wonders which setting the remaining proofs get.

The raised level was a per-message effort level set by a `role: "system"` message. With on-demand compaction, the Claude API beta (`compact-2026-09-04`) where the `compaction` parameter returns a summary block replacing earlier messages, that level is not carried over when the system message falls inside the summarized range.

Until a later message sets a level, turns run at the request's top-level `output_config.effort`. If the request has no such value, they run at the model's default. To restore the level for proofs, the helper sends another `role: "system"` message setting it, right after the student's next new `user` turn, and leaves it in the history.